**How to add Claude Code to devcontainer.json**

The claude-code feature from Anthropic's anthropics/devcontainer-features repository on GitHub performs a global installation of the Claude Code CLI inside a dev container. It needs Node.js and npm in that container, so the configuration depends on what the container already has.

**Step 1. Check for Node.js.** Find out whether the container already has Node.js installed. A container based on a Node.js image is one example, and a container using nvm is another.

**Step 2. For most setups, list two features.** The feature's notes recommend adding the Node.js feature and the Claude Code feature explicitly:

```json
"features": {
    "ghcr.io/devcontainers/features/node:1": {},
    "ghcr.io/anthropics/devcontainer-features/claude-code:1": {}
}
```

The first entry is the Node.js feature, and the second is the feature that installs the Claude Code CLI.

**Step 3. If Node.js is already installed, one entry is enough.** The Node.js feature can be left out and the Claude Code feature used directly:

```json
"features": {
    "ghcr.io/anthropics/devcontainer-features/claude-code:1": {}
}
```

**Step 4. If nvm is pre-installed, use the same single entry.** A container that comes with nvm can take the Claude Code feature directly. In that case the feature uses the Node.js installation that already exists in the container.

Note that the two identifiers sit under different paths: the Node.js feature is under `ghcr.io/devcontainers/features`, while the Claude Code feature is under `ghcr.io/anthropics/devcontainer-features`.